# `plugin_id_hash` on Claude Code's `plugin_loaded` event

`plugin_id_hash` is an attribute on the `plugin_loaded` OpenTelemetry event, which Claude Code emits once per enabled plugin at session start. It identifies each plugin by default, including plugins whose `plugin.name` and `marketplace.name` have been replaced with the string `third-party`. An administrator can use it to count how many distinct third-party plugins are loaded across the organization without turning on real names.